Setting up a channel for Claude Tag, Claude's teammate role in Slack, requires the workspace ID that Slack assigns, a value like `T01ABCD2EFG`. It differs from the `slws_` ID that the Claude Tag API gives each `slack_workspace` object. In Python, with the key in `ANTHROPIC_API_KEY`, this loop prints Slack's IDs and handles pagination without extra code:

```python
client = anthropic.Anthropic()

for workspace in client.beta.organization.claude_tag.slack_workspaces.list():
    print(workspace.slack.workspace_id)
```

The method is `slack_workspaces.list()`, part of a beta for Claude Enterprise organizations only.